**Q: Our code-summary agent has no `bash`, no `write`, only `read`. So any GitHub repository is safe to mount, correct?**

That assumption doesn't hold. In Claude Managed Agents (beta), a mounted GitHub repository is a risk whatever tools the agent holds, and the advice is to mount only repositories you trust.

The `read` tool is exactly what matters here. An agent with `read` loads skills from the repository's `.claude/skills` directory and takes them as agent instructions. No review step sits in between, so nobody on your team approves those skills before the agent receives them. Whoever can write to that directory can supply instructions to your agent, which makes trust in the repository the thing to settle before you mount it.